Kenji is adding a new call to his team's shared HTTP wrapper so that an internal dashboard can show the company's Slack workspaces. The wrapper takes a small map of headers per call, and he needs the exact strings to put there.

His call is List Slack Workspaces (`GET /v1/organizations/claude_tag/slack_workspaces`), part of the beta Claude Tag endpoints of the Claude API. Anthropic's example request pairs a version header with a beta header:

```
anthropic-version: 2026-10-21
anthropic-beta: experimental-claude-tag-2026-10-21
```

Both values contain the date 2026-10-21, which makes them easy to confuse. The `anthropic-version` value is the bare date, while the `anthropic-beta` value has the prefix `experimental-claude-tag-` before it. The reference marks both headers as optional, and the example sends the two together with `Authorization: Bearer $ANTHROPIC_API_KEY`. Kenji can copy all three into his header map to match that example.